Whether setup of the Regulatory Counsel Plugin starts, resumes or is skipped depends on the state of its config CLAUDE.md. A fully populated file means the plugin is already configured, and only `--redo` overrides that. A `<!-- SETUP PAUSED AT: -->` comment leads to an offer to resume from that point. Leftover `[PLACEHOLDER]` markers without a pause comment lead to a choice between starting fresh and resuming at the placeholders. A missing file starts the interview. This logic is the cold-start check of the `cold-start-interview` skill in `regulatory-legal`, part of anthropics/claude-for-legal.